Prophecy DataGPT, a plugin for Claude, is free to get started with. A user signs up for a Prophecy account at the time of connecting. There is also a route for organizations: if the company manages connectors, its admin can add DataGPT for everyone.